**How accounts that never call a tool still affect ranking**

A Claude account that only sends `initialize` or `tools/list` to a published directory server, or that starts connecting and never completes authentication, is left off the Used a tool card but still helps the server's standing. Published Claude directory servers are ordered, highest first, by distinct accounts that sent any MCP message over the last 30 days. The developer portal reports the resulting position as Directory rank, a beta metric.